**If the API withholds a tool's screenshot, does Claude know, or does it carry on thinking it saw something?**

Claude is told, and so are you. When the MCP connector (image beta, header `mcp-client-2026-11-21`) leaves an image out, a `text` block goes in its place. Both Claude and your application receive that block, which states that an image was left out, and the response continues.

The wording of that notice can change, so don't build logic on it. Branch on `type` instead. In Python, given a `response` from `client.beta.messages.create`:

```python
for block in response.content:
    if block.type == "mcp_tool_result":
        images = [item for item in block.content if item.type == "image"]
        print(len(images), "image(s) received")
```

A `text` block can also be ordinary tool output, such as a caption.